**The `mcp_servers` array: required fields**

`mcp_servers` is the array in a Claude Managed Agents (beta) agent definition where each entry defines one connection to a Model Context Protocol (MCP) server. All three fields are required:

| Field | Rule |
| --- | --- |
| `type` | Must be `"url"` |
| `name` | Unique within the agent, 1–255 characters |
| `url` | Endpoint of the remote MCP server, up to 2,048 characters |

On Amazon Bedrock, AgentCore Gateways replace server URLs.

```json
{ "type": "url", "name": "github", "url": "https://api.githubcopilot.com/mcp/" }
```